A query template built for a Console organization gets reused at a civil-engineering firm whose organization is on Claude Enterprise. It narrows Claude usage to one service tier, succeeds with the firm's `read:analytics` key, and returns no rows.

In the beta Usage and Cost Analytics API, every filter works on both `GET /v1/organizations/analytics/usage` and `GET /v1/organizations/analytics/cost`, so switching endpoints won't change the outcome. The organization type is the cause. On Claude Enterprise, filtering on `api_key_id`, `workspace_id` or `service_tier` matches nothing, and the API reports no error for it.

The developer strips those three filters from the Enterprise version of the template and hides the matching controls in the firm's reporting page. Otherwise an empty table would be read as a month in which nobody used Claude.